# Design note: prompting a sub-agent that sees only one document

**Setting.** Alex Albert's Claude Cookbook recipe "Using Haiku as a sub-agent", published March 13, 2024, analyzes Apple's 2023 earnings release PDFs with two kinds of model call. Sub-agents running Claude Haiku 5.5 each pull information from one PDF. The orchestrator, Claude Opus 5.5, writes their prompt and later produces the answer along with a matplotlib graph.

**Constraint.** The user's question spans the whole financial year, yet no sub-agent can see more than one quarter. The request sent to Opus says so explicitly: "Each sub-agent only has access to a single quarter's earnings report." It also says "Output only the prompt and nothing else," and the reply text becomes the sub-agent prompt as it stands.

**What the generated prompt contained.** The sample prompt that Claude Opus 5.5 produced in the recipe makes three choices.

1. *It explains the larger job.* The sub-agent learns that its output will be combined with other agents' extractions from the other quarters of Apple's fiscal year 2023, and it is shown the question being answered.
2. *It restricts the evidence.* The wording is "Extract only information stated in your document. Do not estimate or use outside knowledge." A missing item gets the fixed reply "Not reported in this document."
3. *It fixes a structure.* The extraction is divided into numbered, headed parts, among them document identification, total net sales for the quarter, net sales by category, net sales by reportable segment, and key contributors to changes in net sales.

**Consequence.** All four sub-agents receive the same prompt, so each is asked to report under identical headings and to mark gaps with the same phrase instead of filling them with estimates.